A subtitle-timing tool runs its back end on Google Cloud. Film distributors will pay for their own Claude usage, and the developer needs some way for the servers to show Anthropic that a request truly belongs to this product.

For Linked billing (beta), the mechanism is a client assertion. This is a short-lived JWT that the developer's identity provider issues to the back end, which sends it with requests to `auth.claude.com`, Anthropic's authorization server.

To set it up, an admin opens the app's **Client authentication** tab in the Claude Console and selects the **Identity provider**, meaning the issuer that signs the back end's tokens, such as Google Cloud, AWS, or Kubernetes. If the issuer hasn't been added yet, the admin clicks **Register a new issuer**, fills it in, and clicks **Register**.